Architecture students on Farah's studio review platform receive large drawings from their instructors in the middle of a call. They click, see nothing happen, and click again. Farah wants to show how far the transfer has got and to know when the drawing can be opened.

The Zoom Video SDK for Web reports this through the `chat-file-download-progress` event. Its payload has `fileName`, `progress`, `status` and `fileBlob`. The chat guide in the Zoom plugin for Claude handles it this way:

```javascript
client.on('chat-file-download-progress', (payload) => {
  const { fileName, progress, status, fileBlob } = payload;
  
  console.log(`Download ${fileName}: ${progress}%`);
  
  if (status === 'success' && fileBlob) {
    // File ready
    const url = URL.createObjectURL(fileBlob);
  }
});
```

Two conditions must both hold before the file counts as ready: `status` equals `'success'` and `fileBlob` is present. Until then, Farah displays `progress` next to the file's name.